**My coworker said a browser tab pops up asking you to connect the Claude in Chrome extension when you first set it up in Claude Code. On my Windows laptop nothing opened. Did I miss a step?**

An old version may be the cause. Before Claude Code v2.1.211, that connection tab could fail to open on Windows. When the setup pages won't open, the remedy is to update Claude Code. You can see your current version with:

```bash
claude --version
```

Also note that Claude Code opens this tab only on the first install of its native messaging host configuration file. A later session that rewrites the file doesn't bring the tab back.